The example plugins in `example-plugins.md`, a reference file of the create-cowork-plugin skill in Anthropic's knowledge-work-plugins repository, are built on one base layout. Each has a manifest at `.claude-plugin/plugin.json`, a folder per skill containing a `SKILL.md`, and a `README.md` at the plugin root. The layout holds for the minimal `meeting-notes`, the standard `code-quality` and the full-featured `engineering-workflow` alike.

```
.claude-plugin/plugin.json
skills/<skill-name>/SKILL.md
README.md
```